When the `customHeadersHelper` command fails in Claude Code (v2.1.341 or later), the effect on requests depends on why the header-generating command ran. If it was a rerun after five minutes, or after the interval you set with `CLAUDE_CODE_CUSTOM_HEADERS_HELPER_TTL_MS`, requests keep the previous headers. If it was the first run, or a rerun prompted by an expiring JSON Web Token (JWT), a `401` or a `403`, requests are sent without the command's headers and `/status` displays the error.